**Cleaning up after a poisoned file read: what replaces the tool output?**

*One of my Claude agent's tool results contained planted instructions, and it made several more calls afterwards. New to incident cleanup. What stays, what goes?*

The `tool_result` block stays, since the `tool_use` block that requested it needs a matching result. Its content goes: swap it for a short note, such as "Removed: contained injected instructions."

Next, delete every `thinking` and `redacted_thinking` block after the point where the injected text first appeared, because each can repeat it. Finally, review the tool calls Claude made since that result and undo whichever need undoing; editing the history doesn't reverse actions that already ran.